After a tuning run on a Claude-powered moderation helper for a gaming forum, a reviewer doubts the summary score. He wants to see what happened on the sarcasm cases specifically, and the developer starts copying outputs into a spreadsheet by hand.

A `/claude-api hillclimb` run, which improves an app round by round against a fixed eval, already produces the artifact he needs. At the end of the loop, `report.html` is regenerated one last time, after the final rewrite of `narrative.md`. It is the place to look for per-case detail.

What it gives access to depends on the builder used. The full builder produces a viewer with transcripts. The lite builder points to trace files. The developer can drop the spreadsheet, send the reviewer the path to `report.html`, and let him follow the sarcasm cases into their transcripts or traces.